**Permission configuration for tools (Claude Agent SDK)**

Permission configuration in the Claude Agent SDK decides which tools run automatically and which ones require approval. To pre-approve a custom tool, add it to the allowed tools, which is `allowedTools` in TypeScript and `allowed_tools` in Python. In the TypeScript SDK, you can also require approval for Claude's calls to a tool, or block them, by adding a `permission_policy` for that tool to the config object that `createSdkMcpServer()` returns. This Python example pre-approves the `convert_units` tool on an in-process server named `converter`, held in `converter_server`:

```python
options = ClaudeAgentOptions(
    mcp_servers={"converter": converter_server},
    allowed_tools=["mcp__converter__convert_units"],
)
```